Sending a message and looking up a customer are the two actions available to a simple text-messaging assistant built with the Claude API and the Anthropic Python SDK. The lookup takes a required string, `username`, and gives back that username, an email address, and the customer's previous purchases; its tool name is `get_customer_info`. Sending takes a required string, `text`, which is the content delivered to the user; that tool is `send_text_to_user`. This pair of tools makes up the SMS chatbot example in the Claude Cookbook notebook titled "Tool choice" (published May 15, 2024).